**Trailing underscores: `system_:` and `send_(`**

`system_:` and `send_(` are spelled with a final underscore in the Anthropic Ruby SDK so that they do not shadow Ruby's `Kernel#system` and `Kernel#send`. These spellings are the ones to use everywhere in Claude Managed Agents code written in Ruby. An agent update shows the keyword form:

```ruby
updated_agent = client.beta.agents.update(
  agent.id,
  version: agent.version,
  system_: "You are a helpful coding agent. Always write tests."
)
```